**Finding the destination and the origin of a cross-thread message**

When a primary thread and its subagent threads exchange messages in a multiagent Claude Managed Agents session, a developer may need the destination of an outgoing message or the origin of an incoming one. An outgoing message is recorded as `agent.thread_message_sent`, and its destination is in `to_session_thread_id`. An incoming message is recorded as `agent.thread_message_received`, and its origin is in `from_session_thread_id`.